The founder of a plant-identification app built the prototype in the space that came with her Claude Platform organization. Now she wants to relabel it "Prototype", restrict it to two engineers and retire it later.

That space is the default workspace, which every organization has, and none of those three steps works on it. It can't be renamed: Update Workspace accepts its ID but rejects a new name. It can't be archived or deleted. It also has no member list of its own, because access to it follows each member's organization role.

A newly created workspace suits her plan better. Each additional workspace can be assigned its own members, service accounts, Developer API keys and resource limits. She can have an organization admin create one for the prototype and add the two engineers to it.